A data analyst is checking how records from two plant exports were matched. The report gives a total and a breakdown by type of match, and she wants to know whether the parts are supposed to sum to the whole.

For the Claude for Manufacturing plugin in Anthropic's `claude-plugins-official` repository, the shared file `computed-figures.md` says they must. A subtotal reconciles to its total inside the figures block, the code-produced table that lists every reported number ahead of the prose. The file's example: if 126 records matched, the exact and normalized rows add to 126, and each of those rows equals the sum of the classes it is made of. A block that does not add up is fixed before anything is written from it. Because the rows sit together in the block, the analyst can add them herself without re-running anything.